**My Claude app gets some hard questions wrong. My instinct is to reach for extended thinking first and fix the prompt later if needed. Is that the right order?**

Reverse it. The decision to use extended thinking, Claude's feature for reasoning through a problem before answering, should be driven by data:

1. Decide what accuracy your task needs and run your evaluations.
2. Optimize your prompt.
3. Consider extended thinking only if accuracy on the complex task still falls short.

The order matters because thinking has a price: you pay for every thinking token, and responses take longer. Once you know the accuracy target, your evaluations can tell you whether extended thinking earns that cost, so you aren't guessing.